**Q: I thought every Claude doc forced readers to log in, even with a public link. Someone just opened mine without an account. Bug?**

No, that's expected for newer docs. Most Claude docs created after 4 PM PT on December 14, 2026 and shared with "Anyone with the link" open without a Claude account or sign-in. Older docs open only for people signed in to Claude, and so do all sheets. Link access to a doc or sheet is view-only, so anyone with the link can look at it but can't change it. Visitors who aren't signed in also get a reduced view: they won't see comments, charts, diagrams, or some other parts.